**Q: My team found the first steps with Claude Cowork pretty daunting. Is that unusual, and does it pay off quickly?**

It matches what Anthropic saw. Lina Ochman, Anthropic's Head of U.S. SMB, wrote on September 10, 2026 that getting started with Claude Cowork was the hardest part for many attendees of the Claude SMB Tour workshops. She described Cowork as a new way of working that brings AI and agents into common small business tools such as Microsoft 365, PayPal and Intuit QuickBooks, and noted that new tools often have a steep learning curve. By her account, once owners set up Cowork and implemented a first workflow, such as building a virtual chief-of-staff or automating payroll, the impact was near instant.